**`content_too_large` and `url_sources` for the web fetch tool (Anthropic TypeScript SDK)**

`content_too_large` is an error code of the web fetch tool (`web_fetch`), and the Anthropic TypeScript SDK added it in version 0.125.0, released on 2026-09-10. `url_sources` also belongs to the web fetch tool but came one release later, in version 0.126.0, dated 2026-09-15. Version 0.125.0 therefore had the error code and did not yet have `url_sources`.